# The `extend/` Directory in Anthropic's Agent SDK Workshop

The `anthropics/agent-sdk-workshop` repository teaches SDK patterns through a guided demo and a set of breakouts, the agent exercises kept under `02-breakouts/`. Its `extend/` directory serves two kinds of participant: those who finish the workshop early and those who want to keep building once it is over. The directory holds recipes, which are instructions for extending the repository with components of your own.

None of these recipes introduces a new concept. Each one takes patterns that the guided demo and the breakouts already taught and applies them to something you choose. A participant who has worked through the main material therefore already has the background that the recipes rely on.

Two recipes grow the repository's shared library. The first, `extend/add-a-tool.md`, shows how to add a new tool to that library. The second, `extend/add-a-subagent.md`, does the same for a new sub-agent.

A third recipe works at a larger scale. With `extend/add-a-breakout.md` you create a sixth breakout built around your own use case, and that recipe carries the detailed procedure for doing so.

Because the recipes reuse patterns seen earlier, the workshop recommends keeping a reference card open while you follow them. That card is `docs/CHEATSHEET.md`, which puts every SDK pattern on one page. From inside `extend/`, its relative path is `../docs/CHEATSHEET.md`.